A video-captioning service runs its agent sessions on its own servers. Customers complain about slow starts in the evening, and the on-call developer cannot tell whether jobs are piling up or too few machines are taking them.

Claude Managed Agents (beta) reports this for self-hosted environments, those whose `config` is `{"type": "self_hosted"}`. Such an environment has a work queue, and the WorkQueueStats operation returns its depth, pending items and workers:

```
GET /v1/environments/{environment_id}/work/stats
x-api-key: <key>
anthropic-version: 2026-10-21
anthropic-beta: managed-agents-2026-04-01
```

This endpoint uses `x-api-key` authentication, so the API key goes in that header. The developer can fetch the figures during the evening rush and compare the queue depth and pending count with the worker figure. In the Python and TypeScript SDKs the method is `client.beta.environments.work.stats`.